Twelve schools use a language-tutoring service built on Claude, and each has asked who stores and reviews the safety data behind student conversations. The lead developer has started sketching a separate installation routine for every school.

Enterprise Frontier Safeguards (EFS), in beta for customer traffic on select models, sends encrypted copies of prompts and responses to a bucket that the service or the school holds. The company needs Anthropic's approval to offer it. The organization setup happens only once: accept the terms, connect a bucket, and create workspaces.

After that, two answers decide how each school is onboarded. The first is whether end users can send open-ended prompts and get open-ended output. The second is who holds the key and bucket. The developer should settle both before writing any per-school steps, because the eligibility work differs by path.